A cloud administrator named Aiko manages one team that runs Claude Code through Amazon Bedrock and another that uses Google Cloud's Agent Platform. She likes to keep track of who holds the encryption keys for stored data, and she prefers to manage keys herself where she can.

Claude Code's encryption at rest is set by the model provider, so her two teams get different answers.

On Amazon Bedrock, stored data is encrypted with AES-256 using keys that AWS manages. Customer-managed keys are available through AWS KMS.

On Google Cloud's Agent Platform, encryption uses Google-managed keys. CMEK, the customer-managed key option, is available there.

Aiko can therefore have keys under her own management on both platforms: AWS KMS for the Bedrock team and CMEK for the team on Google Cloud's Agent Platform.